**Why the code owner can focus on intent and risk**

The code owner who reviews and approves a pull request (PR) written by Claude can spend attention on intent and risk when mechanical proof already accompanies the change. That proof is visible in the PR's check run and in the session transcript, to the reviewer and to an auditor who comes later. It consists of toolchain output that Claude ran and pasted: a screenshot diff, a build log, or the literal result of `make test`. Claude Academy's AI-native SDLC playbook treats this material as the governance evidence of the feedback loop, its name for Claude checking its own work.